**Java equivalent of Python tool docstrings**

*In Python, `@beta_tool` picks up my docstring. For the Claude Java SDK I assumed I'd write doc comments on the class. Right?*

Use annotations instead. The Java tool runner (beta) takes descriptions from two Jackson annotations on the tool's input class, the class that holds the tool's parameters. Put `@JsonClassDescription` on the class for the description of the tool as a whole, and put `@JsonPropertyDescription` on each public field for the description of that one parameter.

```java
import com.fasterxml.jackson.annotation.JsonClassDescription;
import com.fasterxml.jackson.annotation.JsonPropertyDescription;

@JsonClassDescription("Look up the opening hours of a library branch")
static class GetOpeningHours {
    @JsonPropertyDescription("Name of the branch")
    public String branch;

    @JsonPropertyDescription("Day of the week")
    public String day;
}
```

Here the first string describes the tool, and the other two describe `branch` and `day`.